Per-workspace spend and rate limits on Claude Platform work in one direction only: downward. A workspace is a subdivision of an organization used to separate projects, environments or teams, and an administrator can give it tighter limits than the organization has. Those settings cannot lift the organization's own limits. When nobody configures a spend or rate limit for a workspace, its limits are the same as the organization's.